Typing "Show weekly signups for the last six months, split by plan" into any Claude chat is enough to start a dashboard, provided the data is already connected. A user can also open the "Artifacts" tab, choose "Data," and describe the result they want. Both routes use Claude Data, and whichever one is taken, the finished work is kept in the Artifacts tab.